Sometimes a GitHub Actions job in anthropics/claude-agent-sdk-python cannot run on the egress-firewall runner or cannot use auto permission mode. The repository's CLAUDE.md rules out skipping or weakening the hardening check. Instead the job and the reason are entered in the exemption table for that protection, and a job excused from auto mode through `EXEMPT_FROM_AUTO_MODE` may not set any permission mode. These tables are found in `.github/scripts/check_workflow_hardening.py`.